The Wix plugin in the Claude marketplace covers more than generating a site. Its listing says that users can connect a custom domain to the site and manage everything in one place. For edits, the listing names two routes: working with the user's AI agent, or opening the site inside the Wix Harmony editor, which offers additional AI tools along with drag and drop.